**Catching budget pauses without an open stream**

When one Claude Managed Agents session is being watched, its event stream shows the pause directly: a `session.status_idle` event arrives with the stop reason `budget_reached` once the spend cap is hit. An operator running many unattended sessions, none of them streamed, does not need to keep connections open for that signal. The way to learn about capped sessions across such a fleet is a subscription to the `session.budget_reached` webhook. Budgets are a beta capability under the header `managed-agents-2026-04-01`.